**Q: A colleague says enabling async tools means recreating our Claude Managed Agent. True? We'd be doing this from Go.**

No new agent is needed, because `AsyncTools` is a field of the session parameters. You turn async tools on in the beta call `client.Beta.Sessions.New` by choosing the `OfEnabled` variant of `anthropic.BetaManagedAgentsSessionAsyncToolsParamsUnion`:

```go
session, err := client.Beta.Sessions.New(ctx, anthropic.BetaSessionNewParams{
    Agent:         anthropic.BetaSessionNewParamsAgentUnion{OfString: anthropic.String(agent.ID)},
    EnvironmentID: environment.ID,
    AsyncTools: anthropic.BetaManagedAgentsSessionAsyncToolsParamsUnion{
        OfEnabled: &anthropic.BetaManagedAgentsSessionAsyncToolsEnabledParams{},
    },
})
if err != nil {
    panic(err)
}
```

`OfEnabled` points to an `anthropic.BetaManagedAgentsSessionAsyncToolsEnabledParams` value, and that struct can stay empty. The session refers to your existing Managed Agent by its stored ID and enables async tools for itself.